**Separation of duties among Anthropic's roles in an EFS bucket**

An Amazon S3 bucket set up for Enterprise Frontier Safeguards (EFS) on Claude Platform does not give Anthropic one broad role. The Terraform setup splits access across seven IAM roles, and some roles are split again by source identity, a label that names the job of a session. The callers live in Anthropic's AWS account `804820989669`, which exists only in the standard AWS regions.

The transcripts role shows the idea plainly. Anthropic roles matching `anthropic-storage-broker-*` call it with one of three identities: `anthropic-efs-transcripts`, `anthropic-efs-transcripts-removal` or `anthropic-efs-transcripts-check`. Through it, Anthropic writes, lists and permanently deletes under `transcripts/`, yet it has no way to read a transcript back.

A different family of callers, `anthropic-review-broker-*`, uses the review role. Deletion belongs to `anthropic-efs-review-removal` alone, and that identity's only S3 actions are listing versions and deleting review cases, summaries and notices. The identities `anthropic-efs-review-cases` and `anthropic-efs-review-responses` each hold all of the role's remaining grants. Under no identity can the review role read a transcript or write, change or delete your responses.

Retained data follows a similar split between soft and permanent deletion. The maintenance role works under `slab/`, `media/` and `slab-manifest/`, where it can soft-delete objects but never removes an object version. Permanent removal of versions is the task of the media-erasure role, which lists `media/`, deletes versions there and does nothing else.

When you check a path against these rules, remember that every grant and rule for retained data holds under `safeguards-data/` as well as at the top of the bucket.